SWE-bench Pro and Terminal-Bench 3 illustrate the two ways a Claude upgrade lowers cost per solved task. On Anthropic's SWE-bench Pro subset, older models already solve most tasks, so the price of each attempt decides the saving: Claude Opus 5.5 at its default `medium` effort solved 92.8% against 91.9% for Claude Opus 5 at its default `high`, for 78% less per solved task. On Terminal-Bench 3, older models mostly fail, so the pass rate decides it: at `high`, Claude Opus 4.8 solved 15% at $63 USD per solved task and Claude Opus 5 solved 41% at $28 USD, a 56% saving.